**`startup_failure_reason` (TypeScript Agent SDK v0.3.274 or later)**

`startup_failure_reason` explains why Claude Code refused to start. It is an optional field of type `SDKStartupFailureReason` on the error arm of `SDKResultMessage`. Claude Code includes it on the result with subtype `error_during_execution` that it writes just before exiting on a known startup failure. Agent SDK v0.3.274 or later is required.

```typescript
if (message.type === "result" && message.subtype === "error_during_execution") {
  console.log(message.startup_failure_reason);
}
```